**Trusted contacts and internal records as proof of key ownership**

A platform has two acceptable ways to establish that returned key values point to its customer's cloud: its own records, or someone at the customer whom it already trusts. The item to confirm depends on the cloud. It is the account on AWS, the project on Google Cloud and the tenant on Azure. Skipping this could put a customer's encryption under someone else's control, since control follows ownership and Anthropic performs no ownership check. On Claude Platform, this confirmation comes first when adding a customer's key for Enterprise Frontier Safeguards (EFS).